**Worked example: reading Claude Code usage in Prometheus**

Kashyap Coimbatore Murali's Claude Code ROI guide says telemetry should reveal whether developers actually use Claude Code, which teams get the most value, and the real cost of a feature or bug fix. Once metrics flow into Prometheus, queries written in PromQL, the Prometheus query language, supply the raw numbers. The results below are the guide's sample values.

Total spend across all sessions comes first:

```promql
sum(claude_code_cost_usage_USD_total)
{} 0.43
```

Grouping by model shows where that money went:

```promql
sum(claude_code_cost_usage_USD_total) by (model)
{model="claude-opus-4-20250514"} 0.429
{model="claude-3-5-haiku-20241022"} 0.0006
```

In this sample, `claude-opus-4-20250514` accounts for nearly all of the $0.43.

Token counts can be split by type, which yields four categories: input, output, cacheCreation and cacheRead.

```promql
sum(claude_code_token_usage_tokens_total) by (type)
{type="input"} 751
{type="output"} 1863
{type="cacheCreation"} 2136
{type="cacheRead"} 78465
```

The same counter grouped by `user_email` reports usage per person, which bears on the question of who is using the tool:

```promql
sum(claude_code_token_usage_tokens_total) by (user_email)
{user_email="user@company.com"} 83215
```

Adding the four type totals (751 + 1863 + 2136 + 78465) gives 83215, the figure shown for the single user in the sample.

A final query tracks how fast tokens are consumed over time. It needs multiple data points before it can work.

```promql
rate(claude_code_token_usage_tokens_total[5m])
{type="input"} 2.5
{type="output"} 6.2
{type="cacheRead"} 261.5
```